To add a Plugin to a Claude Tag Bundle, a caller sends the complete intended list in `plugin_ids`, because that field overwrites the entire list. Newly added Plugins have to be available to the organization; Plugins already in the Bundle may always stay. Sending null or an empty list removes them all, and omitting the field has no effect. In Anthropic's beta organization API, this is Update Bundle Plugins, a POST to `/v1/organizations/claude_tag/bundles/{bundle_id}/plugins`. A GET on that path, named Get Bundle Plugins, reads the current identifiers.